Midpage Legal Research gives Claude three ways to search court opinions: by legal issue, by citation or by keywords. The plugin appears in the Claude marketplace and connects Claude to US case law, along with statutes, regulations and agency guidance. A Midpage account is required in order to run these searches.